A finance lead at a ticketing company reads the instructions written for the new sales assistant. One line says never to issue a refund without approval. She asks the engineers whether that sentence is the only thing standing between the assistant and the company's money.

According to Anthropic's commerce agents guide (Ali Shazal and Matthew Koen, September 2, 2026), it shouldn't be. The prompt is where safe behavior starts, but enforcement lives in the harness, the code that runs around the model. The guide's reasoning is that commerce failures are financial and often irreversible, and a prompt rule is "one injection or one bad sample away from being skipped."

Each safety rule in the guide is therefore enforced in code, on both the consumer agent and the merchant agent. Each is defined once so that every runtime shares it.